A software developer building an importer for lab results needs to know what shapes the numbers can take, from a single volume to a whole time series.

The Allotrope Simple Model (ASM), a JSON-based standard for instrument data, uses three data patterns according to the schema overview in the instrument-data-to-allotrope skill of Anthropic's bio-research plugin. A value datum is a simple value with its unit:

```json
{
  "value": 1.5,
  "unit": "mL"
}
```

An aggregate datum is a collection of related values, listed in a `measurement-document` array inside a `measurement-aggregate-document`; the overview's example groups `viable-cell-density` and `viability` this way. A data cube is multi-dimensional array data. The developer's importer should recognize all three shapes and handle each one separately.